"Provision once, scope by group, manage revocation through the IdP" is Anthropic's summary of how admins can handle Claude's MCP (Model Context Protocol) connectors, where IdP means identity provider. In Anthropic's account, this puts connectors under the security and access controls that cover the rest of the stack, so they are not a separate surface to monitor. The feature that gives admins this workflow is enterprise-managed authorization.